Anthropic's side of a customer-owned storage setup includes a record describing your Amazon S3 bucket, while the bucket that actually holds a workspace's Sealed Safety Data belongs to your cloud account. Keep the two apart when reading Admin API requests for registering, checking, or attaching a bucket in the Enterprise Frontier Safeguards (EFS) beta. The API's name for the record, and only for the record, is External Storage.